**Building CodeRabbit's eval harness for plans, stage by stage**

CodeRabbit, the AI code review platform, uses Claude models to write a coding plan before any code is generated. Anthropic's May 27, 2026 article on the company recounts how the team built an evaluation harness to judge those plans.

**Starting point.** The company's evaluation system for code review was mature. For planning output it had nothing, and building that infrastructure became a project of its own.

**Manual beginnings.** The first version relied on hand-tuned examples and manual inspection.

**Automated scoring.** The team developed a library of LLM judges that scored particular dimensions of plan quality.

**Measuring the code.** Plans eventually produce code, so the team could also check whether the generated code worked, whether it carried extra scope, and how many tokens it took to get there. To isolate what planning itself contributed, the team ran the same task with and without the planning step.

**Tuning the level of detail.** "We didn't realize what the right level of detail was going to be for that plan," said David Loker, CodeRabbit's VP of AI. Overly granular plans went stale the moment the codebase shifted. Overly high-level plans let the agent fill in assumptions, which was the problem the planning layer existed to fix. The harness made possible the iteration needed to find a working level of abstraction.

**Use in model routing.** Results also steer model choice. According to Loker, CodeRabbit uses Haiku wherever it matches Sonnet on a task, and gives Opus more room when the harness shows plan quality improving as a result. His summary was "We don't guess."